**Q: Are there real numbers showing how much more Fable 5 gets done on hard coding tasks when you turn effort all the way up?**

Anthropic reported figures for Claude Fable 5 on FrontierCode Diamond, which consists of the hardest 50 tasks. Effort is the Claude Platform setting for how hard Claude works. At low effort, Fable 5 scored 11.5% and cost $5.35 per task. At max effort it scored 30.9% for $19.00 per task. Going from low to max therefore raised the score about 2.7x, a gain of 19 points, for about 3.5x the cost. The numbers appear in Anthropic's article "Reducing cost and improving performance with Claude Platform" as an example of how cost versus performance shifts across effort levels on one model.